**Q: It seems to me that where you host an agent depends more on your organization than on the agent. Does Anthropic's field experience back that up?**

It does. The December 7, 2026 playbook from Anthropic's forward deployed engineering (FDE) team names three hosts for the runtime and infrastructure: Anthropic (Claude Managed Agents, in public beta), a third-party provider, or your own infrastructure (Self-hosted Claude Managed Agents, which keeps the managed harness while the agent runs on premises). In the team's experience, the choice usually follows existing constraints rather than the agent itself, such as where the data can go, what the platform team already operates, and who will maintain the agent after handover. Teams also weigh how much infrastructure they want, and have the capacity, to manage themselves.